A secret-scanning rule at a parking-garage operator flags an unfamiliar string beginning `sk-ant-oat01-` in the memory dump of its rate-question chatbot. The on-call developer wonders whether someone slipped a permanent key into the service.

That prefix marks the access token returned by Workload Identity Federation on the Claude API. It is short-lived, and it acts on behalf of the service account (a named, non-human identity) that the federation rule targets.

To get it, the Anthropic SDK posts the workload's identity-provider JWT to `POST /v1/oauth/token` using the RFC 7523 `jwt-bearer` grant. Anthropic then runs two checks. The JWT must verify against the issuer's JWKS, the public keys of the registered identity provider, and it must satisfy the match conditions of the federation rule. Only when both pass does the chatbot receive its `sk-ant-oat01-...` token.